**Q: Our single product on Claude Platform has a non-promptable offering and a promptable one. We already have a shared user profile for the non-promptable side. Since it's all the same product, can I send both under that profile for EFS?**

Keep the promptable traffic off the shared profile. When offering Enterprise Frontier Safeguards (EFS), don't send a promptable offering's traffic under a shared user profile, even if one product contains both kinds of offering. The user profile requirements are set for each offering by its classification. Your promptable offering needs a single user profile for each end customer (each of your own customers), or two if that end customer serves Claude to its own customers. The shared user profile marked as non-promptable stays for the non-promptable offering, covering its end customers except those who must be eligible.